**Worked example: following `sources.guest_policy` down to a channel identifier**

Suppose an administrator manages a connected Slack workspace with the `anthropic_beta_claude_tag_slack_workspace` resource from the Anthropic Terraform provider (public beta), and wants to find the channel identifiers related to `guest_policy`, the setting for what Claude does in a channel while a Slack guest is present.

The starting point is `sources.guest_policy`, a read-only block that reports the settings level the policy comes from. Like `sources.environment_id`, it contains six read-only attributes: `default`, `slack_channel`, `slack_default`, `slack_grid_channel`, `slack_parent_channel` and `slack_workspace`. The administrator looks at two of them.

The `slack_channel` level takes one step to reach a string:

```
sources.guest_policy.slack_channel.slack_channel_id
```

That value is the channel's identifier, and its prefix is `slch_`.

Reaching a string through `slack_grid_channel` takes an extra step. This level holds just one read-only attribute, `slack`, which contains Slack's own identifiers for the channel under another workspace. Two read-only strings sit inside it:

```
sources.guest_policy.slack_grid_channel.slack.channel_id
sources.guest_policy.slack_grid_channel.slack.workspace_id
```

The first path gives Slack's identifier for the channel, which opens with `C` or `G`, as in `C0456EFGH`. The second gives Slack's identifier for the workspace that the channel is in, which opens with `T`, as in `T0123ABCD`.

Both routes work the same way for the other settings. Replacing `guest_policy` with `enabled` or `environment_id` in any of the three paths above leads to a string with the same name, meaning and prefix.